Row 10 placeholders in the Compliance API's daily Security posture check stand in for activities missing behind attestations that the endpoint shows. Resolve one when two runs in a row do not show its attestation. Flag that resolution for review, with these exceptions: a newer stored activity for the control explains it, an unresolved row 10 mismatch for the control explains it, or both runs show the `status` `descriptive`. Should the attestation show again, reopen the same placeholder.